The test generation agent template in the plugin-dev agent triggering guide (`triggering-examples.md`) describes an agent that generates tests for code that lacks them. It lists two scenarios in the agent body's "When to invoke" section. Under "Explicit test request", the user names a function, module or feature and the agent produces a comprehensive test suite. Under "Proactive coverage after new code", the assistant has written untested code and tests are generated before the task is declared done.

```markdown
## When to invoke

- **Explicit test request.** The user asks for tests covering a specific function, module, or feature. Generate a comprehensive test suite.
- **Proactive coverage after new code.** The assistant has just written new code with no accompanying tests. Generate tests before declaring the task done.
```